A smart-home controller app describes every device action it supports to Claude on each request, though turning off a lamp needs only one of them. Tool search on the Claude API addresses this by deferring tool definitions so that the ones a task never uses stop adding to the input. Anthropic's tests found a 45% saving with 500 tool definitions attached, and 20% from deferring the toolset of a GitHub MCP server. Latency was neutral, and there was no quality cost for tools the task never needs. Tool search belongs to the broader practice of input trimming, removing unneeded input and context tokens. Trimming took a further 21% to 26% off a small triage agent's bill, also with neutral latency, and accuracy with tool search stayed in the same range as without it.